Four kinds of data reach Anthropic no matter where a Claude Managed Agents (beta) sandbox runs: conversation history, tool results, skills, and memory stores. The sandbox's own contents are what vary. If its files and state also reach Anthropic, you are using a cloud environment. If its files and processes remain on the worker program that executes tool calls on your infrastructure, you are using a self-hosted sandbox.